**Reference card: certificates for a manual MCP tunnel install**

This card covers MCP tunnels on Claude Platform (research preview) installed with Docker Compose and without programmatic access, where you issue certificates yourself with `openssl`.

**What they protect.** The proxy's listener on `:8080` speaks plain WebSocket. A TLS handshake, called inner TLS, takes place within that WebSocket stream using the server certificate. Anthropic verifies the handshake against the certificate authority (CA) that you register in the Claude Console.

| | CA | Server certificate |
|---|---|---|
| Files | `data/ca.crt`, `data/ca.key` | `data/tls.crt`, `data/tls.key` |
| Key | RSA 2048 | RSA 2048 |
| Subject | `CN=mcp-tunnel-ca` | `CN=${TUNNEL_DOMAIN}` |
| Signed by | Itself | The CA |
| Validity | 3650 days | 90 days |
| Where it goes | `ca.crt` is registered in the Console | Both files are named in the proxy config |

**CA extensions.** Three are passed with `-addext`: `basicConstraints=critical,CA:TRUE`, `keyUsage=critical,keyCertSign,cRLSign` and `subjectKeyIdentifier=hash`. Stating them explicitly makes the result independent of the distro's `openssl.cnf` defaults.

**Server extensions.** These come from `data/tls.ext`. The Subject Alternative Name (SAN) must include the wildcard `*.<tunnel-domain>`.

```text
subjectAltName = DNS:${TUNNEL_DOMAIN},DNS:*.${TUNNEL_DOMAIN}
authorityKeyIdentifier = keyid,issuer
extendedKeyUsage = serverAuth
```

**Registration.** Open the tunnel detail page, go to **Certificates** and click **Add certificate**. The **Choose file** button takes `.pem`, `.crt` and `.cer` files, and pasting the output of `cat data/ca.crt` works too. A registered certificate removes the tunnel's **Needs certificate** badge.